# Checklist: Before You Archive a Session That Has Open Workflow Runs

In Claude Managed Agents (beta), a workflow run is the background execution of a program that the agent wrote to run many other agents. A run is open until its `workflow_run.status_ended` event. Go through these points before archiving a session with runs still open.

**☐ You accept that the runs will end.** Archiving ends running runs and idle (paused) runs alike. It is one of five ways a running run ends. The other four are that its workflow completes, the agent stops it, it fails, or its lifetime passes.

**☐ Your code reads `workflow_run.status_ended`.** Whatever the cause, this is the last `workflow_run.*` event for the run, and its `result` tells how the run ended.

**☐ Your records note the archive separately.** The archived run's `result` is `{"type": "stopped"}`. A run that the agent stopped gets the identical value, and the event doesn't distinguish the two. Don't assume that these are the only possible causes of `stopped`, either.

**☐ Your progress view won't mark interrupted phases as done.** A phase is a named stage of a run. When a run ends, any phase still open is closed with `workflow_run.phase_ended`, because each phase that started also ends ahead of `workflow_run.status_ended`. That end event says nothing about whether the phase's work completed.

**☐ You aren't counting on a summary from the agent.** Normally the agent gets a turn to read how a run ended. After an archive or a termination, that turn doesn't come. Other conditions affect it too:

- At the session's budget, or while the primary thread waits on your client, the turn is delayed. With async tools, the agent can read the outcome while a call waits on your client.
- After an interrupt, the turn might not come. Send a `user.message`, or read `result` yourself.